A warehouse supervisor has three notes on his desk: two forklift drivers are leaving, the packaging supplier is raising prices, and a shift lead broke a company policy. He wants to file each under the right heading. The risk-assessment skill in Anthropic's Operations plugin gives examples for each of its risk categories, and three of its six categories match his notes.

Operational risks include process failures, staffing gaps and system outages, so the departing drivers are an Operational risk. Financial risks include budget overruns, vendor cost increases and revenue impact, so the packaging price rise is Financial. Compliance risks include regulatory violations, audit findings and policy breaches, so the broken policy belongs under Compliance. The skill's remaining categories are Strategic, Reputational and Security.